**Reading the server's answer after signing up for alerts**

A student building an email triage agent registers a callback address with an MCP server, checks only that no error came back, and discards the reply. He then can't tell when to renew or whether messages were skipped.

In the MCP Events extension (SEP-3415, created 2026-10-05, status Final), the `events/subscribe` response for a webhook subscription holds those answers:

```json
{
  "resultType": "complete",
  "id": "sub_a3f1c8e2b0d49f7e",
  "refreshBefore": "2026-02-19T16:30:00Z",
  "cursor": "cursor_start_001",
  "truncated": false
}
```

`id` is a handle that the server derives. `refreshBefore` is the authoritative grant: he renews before that time, and `null` means no expiry. `cursor` is a safe-to-persist watermark, a position that he stores and sends on the next refresh. `truncated` is true if delivery started later than the cursor he supplied, which signals that events were skipped.